**Server-side fallback, client-side fallback or your own retry**

Server-side fallback (beta, Messages API) is one of three ways to handle a refusal on Claude Platform. It fits when a single request should yield an answer, or when the app calls the API over HTTP or from a language with no SDK. Client-side fallback is the choice when the SDK should do the retrying, or when the server-side feature doesn't list the app's model or platform. Retrying the refused request on another model from app code fits when the app's own logic determines the model.